`/claude-api latency-optimize` caps the decisions in its first reply about a Claude API project. Leaving aside the multiple-choice restriction questions, that reply hands the developer either no decision or exactly one. The count is of separate things the developer must decide, so a single numbered item that bundles two choices counts as two. The decision is placed last, after the findings, and may only concern something that neither the request nor the repository already settles.